Membership records were the first thing a gym chain made available to Claude from its private network. Now the developer has written a second MCP (Model Context Protocol) server for class timetables and wonders how Claude's requests will tell the two apart.

In MCP tunnels on Claude Platform, a research preview available by requesting access, each such server is an upstream MCP server: an MCP server running in the private network that the proxy routes to. The proxy is Anthropic's routing container, and it picks the destination by hostname.

Every upstream is exposed as one subdomain under the tunnel domain. The membership server has its subdomain, and the timetable server gets another. The proxy also validates that upstream IPs fall within an allowed range, so the new server's address must be inside it. The terms "upstream", "routed MCP server" and "tunneled MCP server" all mean the same thing.